**Producing the manifest XML and the consent URL for the Claude Office add-in**

An admin deploying the Claude Office add-in against Vertex AI, Bedrock, or an LLM gateway may need either of two items: the Azure admin consent URL for the add-in's app registration, or the customized manifest XML for the add-in. Each has its own command in Anthropic's `claude-for-msft-365-install` plugin. The URL comes from `/claude-for-msft-365-install:consent`, and the XML comes from `/claude-for-msft-365-install:manifest`.